Setting up Python access to Claude Models on Google Cloud (Anthropic managed) involves a pip extra and a workspace ID. First run `pip install "anthropic[google_cloud]"` to add the dependencies that the Anthropic Python SDK needs for this offering. Then provide the workspace ID, either by constructor argument (`workspace_id`) or by environment variable (`ANTHROPIC_GOOGLE_CLOUD_WORKSPACE_ID`). The client class is `AnthropicGoogleCloud`, whose status is beta.

```python
from anthropic import AnthropicGoogleCloud

client = AnthropicGoogleCloud(workspace_id="your-workspace-id")
```